An operator theorist liked an approach that the run set aside early, and she asks whether it can still get attention once effort concentrates on a single step. It can, within a limit. In an escalated wave of `/math-proof:siege`, from the math-proof plugin, which begins at round ESC_ROUND while no complete proof or refutation is in hand, at most two queries may go anywhere other than the missing statement, the one step the proof lacks. Those two may go to routes the main line does not descend from, which the summary lists as 'set aside, not refuted' and keeps open to re-attack. At most one of the two may instead check a single PROVED step the chain rests on that no separate query has yet checked. Every other query in the wave aims at the missing statement.